**Q: Hi, newbie here! I can't predict what my users will ask Claude to do, so I'm stuck trying to map out the steps. Am I approaching this wrong?**

Your situation calls for an agent rather than a workflow. A workflow is a predetermined series of calls to Claude, and it fits when you can picture the exact steps in advance. You can't, which is why mapping them out has stalled.

Use an agent when you're not sure exactly what task, or what task parameters, you'll give to Claude. In an agent, you provide Claude with a goal and a set of tools, and Claude figures out how to complete the goal through those tools.